`result.result.message` holds Claude's response message for a Message Batches API result whose type is `succeeded`. In the TypeScript SDK, its `content` is a list of blocks. The text is read by looping over them and taking `block.text` where `block.type === "text"`. Here `messageBatch` is the batch returned at creation.

```typescript
for await (const result of await client.messages.batches.results(
  messageBatch.id,
)) {
  if (result.result.type === "succeeded") {
    for (const block of result.result.message.content) {
      if (block.type === "text") {
        console.log(`[${result.custom_id}] ${block.text.slice(0, 100)}`);
      }
    }
  }
}
```